An identifier that begins with `svac_`, such as `svac_01SDCCSbTxrXDpWc1phhtcfK`, refers to a service account in the Claude API. Service accounts are the named workload identities that federation rules target within an organization. This kind of prefixed value is called a tagged ID, and it appears in the `id` field of the `ServiceAccount` object that the Create Service Account endpoint returns.